**Add plugins in Claude for Government**

Add plugins, found on the Plugins card in Claude for Government, is how an administrator brings in a plugin, which is a package of skills and commands for Claude Desktop. After selecting it, the administrator drops in the plugin's file and reviews the preview that appears. The last steps are choosing how members get the plugin and then adding it.